`day_records.json` is the file in which `pulse_compute.py`, the morning-plant-pulse compute engine of Anthropic's Claude for Manufacturing plugin, writes one record for each production day that the exports cover. Every record carries all the fields of the contract in `shared/contracts/pulse-day-record.md` and is keyed in this form:

```
<site>_<YYYY-MM-DD>
```

The record for the day that was asked for has `backfilled: false`. The remaining records are the first-run back-fill.